**Wait, is the Claude Code tool for spawning subagents called `Task` or `Agent`? The init message in my Python Agent SDK app lists `Task`.**

Its current name is `Agent`; `Task` is what it used to be called. This built-in Claude Code tool launches a new agent that works through complex, multi-step tasks autonomously.

The old name hasn't disappeared. `Task` still works as an alias, provided the tool is available to the session. What you're seeing in the init `SystemMessage` is deliberate too: for backward compatibility, its `tools` list reports this tool under the name `Task`. So a `Task` entry in that list refers to the same tool as `Agent`, not to a separate one.